**Richer telemetry for a Claude Code dashboard**

Gustavo, an observability engineer, charts Claude Code activity from OpenTelemetry data. He wants to see why model requests ended and how `@`-mentions resolved, and his queries are cluttered with casts that turn text into numbers.

Two releases dated April 28, 2026 helped. Claude Code 2.1.121 added `stop_reason`, `gen_ai.response.finish_reasons` and `user_system_prompt` to LLM request spans, with `user_system_prompt` gated behind `OTEL_LOG_USER_PROMPTS`. Version 2.1.122 added the `claude_code.at_mention` log event for `@`-mention resolution and began emitting numeric attributes on `api_request` and `api_error` log events as numbers instead of strings.

Gustavo groups spans by `stop_reason`, counts `claude_code.at_mention` events, and drops his casts for data from 2.1.122 onward. Records from older versions still hold those values as strings.